**Trading comps query in the S&P Global IB/M&A tear sheet**

The valuation and comps query in the investment banking / M&A reference of S&P Global's tear-sheet skill decides where comparable companies come from. If the user supplied specific comparables, Claude queries each one. Otherwise, Claude uses the competitors tool to identify 3-5 public peers. For each peer it pulls EV/Revenue (NTM), EV/EBITDA (NTM), revenue growth % and EBITDA margin %. EV is enterprise value, and NTM means next twelve months, so those two multiples are forward-looking.